Scattered `console.log` lines surround every Claude call in a TypeScript flashcard generator for nursing students, and the developer is tired of matching them up by eye. The project has no tracing libraries installed.

The Anthropic TypeScript SDK supports OpenTelemetry and can emit a span (a record of one operation) for each request it sends. One command installs the SDK or upgrades it to the latest version:

```bash
npm install @anthropic-ai/sdk@latest
```

Because this project has no OpenTelemetry SDK yet, it also needs four packages, which provide the OpenTelemetry SDK with a console exporter for printing spans:

```bash
npm install @opentelemetry/api @opentelemetry/sdk-trace @opentelemetry/context-async-hooks @opentelemetry/core
```

That second command is only for applications that don't already use the OpenTelemetry SDK. Afterward the developer registers a tracer provider, the object that creates spans and passes them to the exporter, before the first call to be traced.